**The meal plan prompt with quality guidelines**

The meal plan prompt in Claude Academy's Claude with Amazon Bedrock course shows quality guidelines, meaning listed qualities for Claude's output. It states the task, inserts four input values through placeholders, and closes with a numbered list.

```
Generate a one-day meal plan for an athlete that meets their dietary restrictions.

- Height: {prompt_inputs["height"]}
- Weight: {prompt_inputs["weight"]}
- Goal: {prompt_inputs["goal"]}
- Dietary restrictions: {prompt_inputs["restrictions"]}

Guidelines:
1. Include accurate daily calorie amount
2. Show protein, fat, and carb amounts
3. Specify when to eat each meal
4. Use only foods that fit restrictions
5. List all portion sizes in grams
6. Keep budget-friendly if mentioned
```